**After my driver returns a zoomed-in crop, are Claude's next click coordinates relative to the crop?**

No, they still refer to the full screenshot. In the beta computer toolset of the Claude Python and TypeScript SDKs, the `zoom` tool returns an image for a `region`, but that image does not set up a new coordinate space. Whatever points arrive next are pixel positions in the full screenshot, just as before the zoom. Your `BetaAbstractComputerToolset20260801` subclass therefore needs no zoom offset or zoom scale when handling later clicks. If it returns 1280x720 screenshots of a 2560x1440 display, a click at `[640, 360]` after a `zoom` still converts to display pixel `(1280, 720)`.